**Everyone lost access right after the seat change: what to check first**

When users in a Claude Enterprise org are unexpectedly shut out just after the move from Standard and Premium to Claude Enterprise seats, an admin should open Organization settings → Usage before looking anywhere else. A cap of zero dollars that was once placed on usage credits does not reset during migration and can lock out the whole org at once. The setting to inspect is the org-level spend limit.